**`it crashed the hooks worker`**

`it crashed the hooks worker` ends the line that Claude Code writes when it unloads a mod for bringing down the worker thread that all installed mods share. The mod's name comes first:

```
first-mod was unloaded: it crashed the hooks worker
```

The worker either stopped responding or crashed, and Claude Code traced the problem to the named mod. One cause is a hook that blocks the thread, such as a loop that never awaits. The remedy is to fix that hook.